# Planning memo: a nightly review job on Claude Managed Agents

**Goal.** Each night, a new session reads an application repository at a known commit alongside a shared library, and writes a review.

**Layout.** Managed Agents mounts repositories through `github_repository` entries in the session's `resources` array, one entry for each repository, so this job has two. Without `mount_path`, a repository is cloned to `/workspace/<repo-name>`. That default suits the application, which lands in `/workspace/app`. The library gets an explicit path so that prompts can refer to it by a short name.

**Revisions.** `checkout` accepts a commit or a branch and otherwise falls back to the default branch. The application is pinned by `sha`. The library follows `main`.

```ts
const session = await client.beta.sessions.create({
  agent: agent.id,
  environment_id: envId,
  resources: [
    {
      type: 'github_repository',
      url: 'https://github.com/owner/app',
      authorization_token: process.env.GITHUB_TOKEN,
      checkout: { type: 'commit', sha: commitSha },
    },
    {
      type: 'github_repository',
      url: 'https://github.com/owner/shared-library',
      authorization_token: process.env.GITHUB_TOKEN,
      mount_path: '/workspace/lib',
      checkout: { type: 'branch', name: 'main' },
    },
  ],
});
```

In this TypeScript call, `agent` is an existing agent, `envId` identifies the environment that configures the container, and `commitSha` is the revision under review.

**Skills.** The application keeps review skills in its root `.claude/skills` directory, and mounting loads them. Discovery happens a single time per session, against what was checked out at the start, so the pinned commit also determines which skills load. The job has to run in a cloud sandbox for this, since the behavior is limited to those.

**Startup time.** The platform caches repositories. Because every night uses the same two, runs after the first start faster.